When an organization has deployed `managed-mcp.json` for Claude Code, it can permit two other MCP sources next to that file. Letting the built-in Claude in Chrome server run takes `allowClaudeInChromeWithManagedMcp`. Loading the claude.ai connectors that Claude Code fetches on its own takes `allowAllClaudeAiMcps`. User, project and local settings files are not valid places for either key; only the organization's managed settings are.